**`~/.aws` or `~/.aws/` in a Claude Code sandbox entry**

Writing a directory with or without its final slash makes no difference to which directory a Claude Code sandbox entry matches: `~/.aws/` covers exactly what `~/.aws` covers. The two are equivalent because Claude Code removes the trailing slash from a directory path. This handling applies to the path arrays of the `sandbox.filesystem` setting, such as `allowRead` and `denyWrite`.